Understanding how a three-statement Excel template fits together means seeing both cell relationships and tab flow. Formulas → Trace Precedents gives access to precedent and dependent tracing, while Formulas → Name Manager lists named ranges that may govern key inputs. At the tab level, a typical chain runs Assumptions → IS → BS → CF, from assumptions through the Income Statement and Balance Sheet to the Cash Flow Statement, with supporting schedules linked to the main statements. Mapping all of this and recording the line items before populating is what Anthropic's 3-statement-model skill asks of Claude in Step 1.